Letting someone look at the Security posture page in claude.ai without being able to attest, clear an attestation, or switch the page off and on calls for a custom role whose **Security posture** row is set to **Can view**. The member's role type on the Members page must be **Custom** for the role to count. One consequence deserves a check before granting it: all comments that an Owner sees on the page become readable by this member too.